A release engineer named Tomás wants his deploy script to start Claude on a post-deploy check. He has filled in most of a web form, but the button that would save it won't respond, and he can't tell why.

Tomás is on the full-page **New scheduled task** form for Claude Code cloud scheduled tasks, saved prompts that run automatically in the cloud (research preview; Pro, Max, Ultra, Team and Enterprise plans). When **Create** is unavailable, hovering over it shows what the form still needs. Once he supplies that and clicks **Create**, the task's detail page opens.

He chose an API trigger, which starts the task through an HTTP request, so an **API token** dialog also opens after he clicks **Create**. The token in it is shown only once, so Tomás has to copy it right then.